**Review of a cost-reduction plan for a Claude app migration**

The submitted plan moves an app to a current Claude model on the Claude API and scores candidates with an eval:

> 1. Keep the old prompt and thinking configuration, since requests still succeed.
> 2. Pick a model at default effort.
> 3. Tune effort upward for quality.
> 4. Include the frontier tier as a cost candidate.

**On step 1.** Successful requests do not show that the configuration is harmless. In a measured migration, the period-correct legacy thinking configuration ran on every model and quietly inflated cost, which is worse than crashing because nothing draws attention to it. The old prompt deserves scrutiny as well. With a heavily dated, extended prompt, a model upgrade alone hardly changed accuracy, while an audit of that prompt recovered over ten times the gap. Lightly planted cruft gave about 2×, so the staler the prompt, the larger the multiple.

**On step 2.** Choosing the model first hides the cell where a stronger model runs at lower effort. Sweeping the full grid would expose it, at the price of every cell, most of them expensive. Please treat model × effort as a single surface and use a staircase walk, a monotone path along the quality-floor boundary.

**On step 3.** More effort does not reliably buy quality. One measured model family scored lower at high effort than at low on single-run screens, a tie inside the ~±6 noise band, and used 1.7× the tokens.

**On step 4.** A frontier tier above the default top row belongs outside the grid as a quality probe, subject to a per-workload cost-plausibility screen. It has repeatedly cost more than the top row's medium cell, about 7× the winner in one migration.